Lucía administers software subscriptions for an engineering firm with offices in two countries. Reviewing the firm's Claude Team plan, she wants to know which place's tax rules the subscription falls under, and which piece of account information decides that.

For a Claude Team plan, the billing address determines the tax jurisdiction, meaning the place whose tax rules apply. Lucía should therefore look at which address is recorded as the plan's billing address. The Claude Help Center article "Understanding your billing address and tax calculation" explains how to view or update it. If she finds that the address needs to change, the timing matters: updates to billing details apply only to future billing cycles, and invoices that were previously completed cannot be updated retroactively.